Ingrid tests mobile releases for a concert ticketing business. She is writing a checklist for how the iPhone app closes out each kind of Zoom support interaction, and she asks whether one call finishes them all and whether users must always be signed out afterward.

The answer to both questions is no, going by the iOS lifecycle reference in the contact-center skill of the partner-built Zoom plugin in Anthropic's knowledge-work-plugins repository. Cleanup in the Zoom Contact Center iOS SDK ends engagements with service-specific methods:

- `endChat`
- `endVideo`
- `endScheduledCallback`

Signing out is conditional. Service `logout` or uninitialize patterns are used when the flow design needs them. Ingrid gives each of the three end methods its own line on her checklist, then asks the developers which of their flows were designed to call `logout` or to uninitialize the service.